**Planning conversation: tooling for a due-diligence project on Claude Platform**

Two engineers reviewed what the May 2026 releases offered for researching acquisition targets.

**Priya:** We need public filings with citations. Is there anything built in?

**Tomas:** The web search tool started returning richer SEC filing data on May 18, 2026. It was meant to make it easier to ground due-diligence workflows, earnings analysis and financial research agents in primary sources, with citations.

**Priya:** Our deal notes are behind an MCP server on the private network.

**Tomas:** MCP tunnels was released for connecting to servers like that. It came out on May 19, 2026 as a research preview, so the plan should record that status.

**Priya:** The long-running work will be a Claude Managed Agents session. Suppose an analyst wants another MCP server added after the session has started.

**Tomas:** Another May 19 change covers it. Claude Managed Agents began allowing updates to the agent's MCP server and tool configurations associated with an active session.

**Priya:** One of our MCP tools exports whole contract sets, around 300k characters. Will we have to trim them ourselves?

**Tomas:** That is three times the spill threshold. From May 19, any output over 100k characters, about 25k tokens, from `agent_toolset` or MCP tools was spilled automatically to a file in the sandbox. The model saw a shortened preview along with the file path.

**Priya:** So the rest is lost?

**Tomas:** No. The full export stays in that file, and the model can read it from the path it was given.